The data layer of TreppMCP, Trepp's connector on the Claude marketplace, covers four kinds of records: commercial properties, loans, CMBS (commercial mortgage-backed securities) deals and bonds. Trepp calls this coverage authoritative. Within the layer, a user can resolve a property by its address and can screen populations by geography, property type, performance, vintage or deal structure.